**Briefing: the Airwallex plugin for Claude**

The Claude plugin marketplace on claude.com includes a plugin named Airwallex, listed at https://claude.com/marketplace/plugins/airwallex. Its maker is Airwallex, the company whose name it carries.

The listing describes the plugin in a single line: "Airwallex CLI plugin for Claude — skills for payments, billing, invoicing, beneficiary creation, card provisioning, and cashflow management." CLI is the usual abbreviation for command-line interface, a way of working with software through typed commands.

That description names six areas in which the plugin supplies skills:

1. Payments
2. Billing
3. Invoicing
4. Beneficiary creation
5. Card provisioning
6. Cashflow management

Two of these terms come from general financial vocabulary. A beneficiary is the party that receives a payment, so beneficiary creation means setting up such a recipient. Cashflow is the movement of money into and out of a business.

Alongside the description, the marketplace entry credits the plugin with the label "Made by Airwallex" and carries a link for viewing the plugin's code. When the listing was recorded, its install count stood at 98.